`max_tokens` (`maxTokens` in Java and PHP, `MaxTokens` in C# and Go) includes thinking on Claude Opus 5.6. A low value can therefore cut off a long turn. Recommended starting points are 128,000 for agentic coding, or 64,000 for other work at `xhigh` or `max` effort. Requests with limits that large should stream the response.